**Q: We call Claude Fable 5.2 through the API, and our staff are on a usage-based Enterprise plan. Does the "half your weekly limit included" deal cover either of those?**

Neither one. On the Claude API, access to Claude Fable models (Fable 5.2, 5.1, and 5) is billed at standard API rates. Usage-based Enterprise plans are billed the same way, at standard API rates.

The allowance you're thinking of, up to 50% of weekly usage limits at no extra cost, belongs to Max, Ultra, premium seats on Team plans, and premium seats on seat-based Enterprise plans. To estimate costs for your setup, check Anthropic's API pricing page, which lists current per-model prices.